Debugging AI agents is a job that can be handed to other agents, and one legal AI company did exactly that. Using Claude, a team there built a set of agents dedicated to debugging the company's other agents. The company was EvenUp, which makes an AI platform for personal injury firms, and the team was that of Principal Machine Learning Engineer Emre Yamangil, according to Anthropic's case study.